**Worked example: what changes for the Claude Files API when the model or platform changes**

A recipe app uploads food photos through the Files API, which stores each photo and returns a `file_id` for reuse. Today it calls `claude-sonnet-4-6` through the Messages API on the Claude API. Its developers consider four questions in turn.

**1. Does switching to `claude-opus-5-5` affect Files API access?** It does not. Availability is not tied to selected models: each listing of Messages API or Managed Agents support covers all models on that platform. Images are also supported on all current Claude models, so the `image` blocks that cite a `file_id` remain valid.

**2. Is the support different on Claude Platform on AWS?** It is identical. The Claude API, Claude Platform on AWS, and Claude Models on Google Cloud (Anthropic managed) all show the status Available for both the Messages API and Managed Agents, for every model.

**3. Can a Managed Agents session work with the photos?** Managed Agents can mount uploaded files in the session's sandbox, or take a `file_id` in an `image` block of a `user.message` event. This works with all models on the three platforms named above. It would rule out a later move to Microsoft Foundry (hosted on Anthropic) for that part of the app, as Foundry is not among the platforms that support uploaded files with Managed Agents.

**4. What data-handling status applies to the uploads?** The status is attached to the `/v1/files` endpoint. The Files API is marked "Not eligible" for zero data retention (ZDR) and "Not eligible" for HIPAA, the US health privacy law, so data sent to that endpoint is covered by neither.